Staff at a translation agency keep pointing Cowork in Claude Desktop at whatever folder is handy, so finished files end up scattered across desktops and download folders. The operations lead wants work done in the project folders only.

The policy key `allowedWorkspaceFolders` handles this. It sets the filepath or filepaths that a user can mount to Cowork. Its type is a JSON string array, and its default is unrestricted. An administrator on a Team or Enterprise plan lists the project paths and deploys the key through a macOS configuration profile for `com.anthropic.claudefordesktop`, or through Group Policy or Intune on Windows.

On the Enterprise plan, the control is also available in Organization settings (beta, Claude Desktop 4.29.0 or later), where no device management tool is needed. If a policy on a computer sets the key, that policy wins on that computer, even when it's less strict.